**Limit of `ant auth login` profiles in Ruby, through at least gem 2.22.0**

An `ant auth login` profile is one of three credential sources that `Anthropic::Client.new` can resolve in the Anthropic Ruby SDK, alongside the `ANTHROPIC_API_KEY` and `ANTHROPIC_AUTH_TOKEN` environment variables. The profile option has a limit: through at least version 2.22.0 of the `anthropic` gem, the client never renews that sign-in. Ruby code for Claude Managed Agents on those versions can use the sign-in, but it cannot count on the client to refresh it.